An event planner named Hana has a scatter of Zoom boards for an upcoming conference. She wants her assistant's script to gather them into the conference's group, and to pull out two that belong to another event.

One path in the Zoom Whiteboard API does both jobs, and the HTTP method decides which. The Whiteboard reference in the Zoom plugin, a partner-built Claude plugin in Anthropic's knowledge-work-plugins repository, lists the two operations under its Project tag:

```
POST   /whiteboards/projects/{projectId}/whiteboards   Movewhiteboardstoproject
DELETE /whiteboards/projects/{projectId}/whiteboards   Removewhiteboardsfromaproject
```

POST, with operation ID `Movewhiteboardstoproject`, moves whiteboards to the project named by `projectId`. DELETE, with operation ID `Removewhiteboardsfromaproject`, removes whiteboards from that project. Hana's script sends POST for the conference boards and DELETE for the two that do not belong.